The sector-overview skill in Anthropic's anthropics/financial-services repository delivers a Word document or PowerPoint plus an Excel appendix with detailed company data. The main file contains a market overview and sizing, a competitive landscape map, a company comparison table, a valuation summary, and key charts for market growth, share trends and valuation history. The skill's notes say that "Charts are essential" and name three: a market size waterfall, a competitive positioning matrix and a valuation scatter plot.